One provider block isn't enough if Terraform should manage both a Claude Console organization and a Claude Enterprise organization, since they are separate. Each gets its own block through the Anthropic Terraform provider's multiple identities. Claude Tag resources depend on the Enterprise one, as the beta Claude Tag API is available only there. To fill in that block, go to **Settings > Account** in claude.ai while the Enterprise organization is active. The **Organization ID** displayed on that page is what belongs in `organization_id`.